**Model calls missing from traces of self-hosted sessions**

Gaps in your traces, where model calls from self-hosted Claude Code sessions don't show up, can be caused by the route those calls take. If you rely on OpenTelemetry tracing for the Claude API and the sessions send their requests through the self-hosted Agent Proxy (public beta), such omissions are a known limit. The tool to observe these sessions with is Claude Code monitoring.